**Q: We have our own investigation process and report format written down. If we hand that to claude-tag-oncall, our doc overrides everything built in, doesn't it?**

It overrides a lot, but not everything: safety rules are never overridable. When `oncall-init`, the setup skill of the claude-tag-oncall plugin, reaches a team's runbook doc or repo that carries standing instructions, it asks whether to import them. Such instructions can be a CLAUDE.md, or a doc laying out the team's investigation process or report formats. If the team says yes, every investigation reads that doc first, and its process and format instructions take precedence over the skills' built-in defaults, report templates included.